# Decision guide: how to follow scheduled runs in Claude Desktop on 3P

Claude Desktop on third-party (3P) can run a saved prompt on a schedule, and it reports the results in several places. Pick according to how much interruption you want.

**You want to hear about runs as they happen.** Leave notifications on. The app sends a desktop notification in four situations: a run finishes, fails, waits for you, or can't start. In version 20.10192.0 or later, the notification for a finished run can include a line where Claude states what it found. Expect some quiet runs anyway, because Claude can end a recurring task's run without a notification when there is nothing new.

**You want fewer alerts from tasks but want to keep other notifications.** In 20.10192.0 or later, open **Settings**, go to **Notifications**, and turn off the **Scheduled tasks** switch. It affects only the notifications about scheduled runs. With it off, you also lose the alert that a run is waiting for you, so check the app yourself.

**You prefer to glance at results when it suits you.** Use the sidebar for tasks in the Claude tab. A task gets its own row as long as it is turned on, and the row is marked for a latest run that failed, is waiting for you, is unread, or is running.

**You want to review a finished one-time task in the Code tab.** The **Scheduled** page there omits such tasks at first. Select **Include completed** in the page's sort menu, and they appear in the list.